**`hooks` and non-empty HTTP hook lists in `managedSettings`**

`hooks` is ignored by Claude Code when an application passes it in the Agent SDK's `managedSettings` option, and so are `allowedHttpHookUrls` and `httpHookAllowedEnvVars` when they contain entries. These belong in the SDK `settings` option. By contrast, this `managedSettings` value takes effect:

```json
{ "disableSkillShellExecution": true }
```

It needs Claude Code v2.1.309 or later, or TypeScript Agent SDK v0.3.309 or later. Like other parent settings (those supplied by the host application), it can be ignored on an administrator-managed machine unless the administrator lets an embedding host add policy.